ai-research-builder, one of the skills in the Enginy plugin for Claude, researches every company on a list with one question. According to the marketplace listing, it does so by creating and testing AI Research fields or AI variables. Those fields or variables serve three stated uses: classifying accounts, scoring prospect fit, or saving facts for personalization.